**Settings the refusal fallback middleware leaves alone, and `between_tools`**

The beta client-side refusal fallback middleware in the Claude SDKs forwards your settings to the fallback model without adapting them. An effort level or `speed` that the fallback model doesn't support produces that model's 400 error, so set suitable values on the fallback entry. One setting is converted:

```json
{"thinking": {"type": "between_tools"}}
```

A retry sends this as `disabled`, unless the entry's own `thinking` applies. Streaming retries in TypeScript, C#, Java and Ruby use only an entry's `model` and `speed`.